**Decision guide: shaping a file upload tool for Claude**

These choices come up when a remote MCP server, listed in Claude's Connectors Directory and serving revision 2026-07-28, starts to receive files through `io.modelcontextprotocol/files`. The extension is experimental, so expect breaking changes. A file argument is a top-level tool argument that takes a user's file, and its file object carries the `x-mcp-file` marker.

**Extend a current tool, or add one?** Add one. A client without the extension has no reliable way to fill a file argument, and a tool that people use today can break if it gains one.

**Which schema fits the tool?**

| Need | Schema |
|---|---|
| One file | The file object, with its standard `properties` and `required` |
| A file that the call may go without | `anyOf` of the file object and `{"type": "null"}` |
| More than one file | An array with the file object as `items` |
| A digest that the server verifies | `digest` added to the file object's `required` |

In each case `x-mcp-file` stays on the file object itself. The `anyOf` for an optional file belongs to the argument and not to the root of `inputSchema`.

**Hide the tool from requests that don't declare the extension?** No. If an account is shown the tool at all, return it in each `tools/list` response to that account, whether or not the request declares the extension. Decide about support later, by reading what each `tools/call` declares in `params._meta`.

**Which annotations?** When the tool saves the file, give it a `title` and set `readOnlyHint` to `false` and `destructiveHint` to `true`:

```json
"annotations": { "title": "Save to folder", "readOnlyHint": false, "destructiveHint": true }
```